Every issue of a trade magazine goes through the same chain of reviewers, and the managing editor is tired of rebuilding that chain each month. She wants a reusable pattern that she can look up, and revise when a colleague changes roles. The Adobe Workfront plugin in the Claude marketplace handles approval templates with four listed tools. Two are named for locating templates: `approvals_list_templates` lists them, and `approvals_search_template_by_name` searches for one by name. The other two are named for writing them: `approvals_create_template` makes a new template, and `approvals_update_template` changes one. For the editor, creating matches the first setup, listing or searching matches the monthly lookup, and updating matches the staff change.